**What's the recommended way to have a recent Claude model reason before answering, using the C# SDK?**

For Claude 4.6+ models, use adaptive thinking, a mode in which Claude decides dynamically when to think and how much. That advice covers Fable / Mythos 5/5.1/5.2, Opus 4.6+, and Sonnet 4.6+. The Anthropic C# SDK exposes it as `ThinkingConfigAdaptive`, assigned to the `Thinking` property:

```csharp
using Anthropic;
using Anthropic.Models.Messages;

AnthropicClient client = new();

var response = await client.Messages.Create(new MessageCreateParams
{
    Model = "claude-opus-5-6",
    MaxTokens = 16000,
    Thinking = new ThinkingConfigAdaptive { Display = Display.Summarized },
    Messages = [new UserMessageParam { Content = "Solve: 27 * 453" }],
});
```

There is no token budget to pick in this mode. The `Display.Summarized` setting opts in to receiving thinking text in the response.